A travel-expense product reaches Claude through Amazon Bedrock today. Next quarter's roadmap adds a reconciliation feature on Managed Agents, and the architect wants Claude to keep matching its reasoning depth to each step. She needs to know which platforms offer that pairing.

The behavior is adaptive thinking, where Claude chooses per request whether to think and how much. Three platforms have it through both the Messages API and Managed Agents:

* Claude API
* Claude Platform on AWS
* Claude Models on Google Cloud (Anthropic managed)

Amazon Bedrock and Amazon Bedrock (bedrock-runtime) list it for the Messages API only. Her existing Bedrock calls can use it on a supported model, with `thinking` set to `{"type": "adaptive"}`. For the Managed Agents feature, she should look at one of the three platforms above, where adaptive thinking in Managed Agents is always on. Supported models vary by platform.